Two people split the work on a sheet-music practice coach that runs on ECS. One writes the Python code that requests an AWS token, and the other fills in the Anthropic settings. They need to agree on the string that says whom the token is meant for.

In Workload Identity Federation, that string is the audience. A federation rule, which maps AWS-signed tokens to an Anthropic service account, has an `audience` field in `match`. It is compared with the audience that the workload passes to AWS STS `GetWebIdentityToken`. The value to use for the Claude API is `https://api.anthropic.com` on both sides:

```python
sts = boto3.client("sts", region_name="us-east-1")
resp = sts.get_web_identity_token(
    Audience=["https://api.anthropic.com"],
    SigningAlgorithm="RS256",
    DurationSeconds=300,
)
```

```json
"match": {
  "subject_prefix": "arn:aws:iam::123456789012:role/practice-coach",
  "audience": "https://api.anthropic.com"
}
```

The client is pinned to a region because `GetWebIdentityToken` is available only on regional STS endpoints.